**My team built a backend with a few MCP servers behind it, and it should receive agent tokens. How do I register it with our self-hosted Claude Managed Agents deployment on Kubernetes?**

Add an entry for it to `agent_identity.direct.audiences`, the list of receivers that can get a token. An entry has two parts: `audience`, which is a URL, and `urls`, the URL prefixes of that receiver's MCP servers.

The setting is file only, with no environment variable and no default. On Kubernetes the file is the `server.config` value of the server Helm chart, edited in your values file; on Docker Compose it's `compose.config.yaml`. Setting it turns agent identity on, so `agent_identity.issuer` and exactly one signing key location are needed too.